ip-fto-search is the freedom-to-operate (FTO) skill in the Patsnap IP Plugin, made by Patsnap and listed in the Claude plugin marketplace. It is meant for FTO research on a product that has been confirmed, together with that product's target countries. The skill screens candidate patents, lets the user choose which of them go into claim analysis, and builds claim charts.